Suppose a skill from a Model Context Protocol (MCP) server tells the model to run a bundled script, or any command at all, through one of the host's code-execution tools. The host has to hold that tool call until the user has explicitly approved that particular skill. Hooks and frontmatter scripts, which the host parses itself, are the other route to execution: the host either ignores them or gates them on the same approval. Together these MUST-level duties form the "no implicit local execution" rule of SEP-2640, the MCP Skills Extension, created 2026-04-23 and now Final.